**Q: An assistant message in a Compliance API local session transcript is tagged `client_asserted`. Does that mean someone tampered with what Claude said?**

Not by itself. On GET `/v1/compliance/apps/sessions/local/{local_session_id}/messages`, each message has a `provenance` field describing where its content came from. The type `client_asserted` marks assistant content that the client supplied as conversation history, rather than content Claude produced during this session. The message's `content` shows what the model received, but its authorship is not verified. This can result from normal request or client processing, not only from client modification, so the tag alone doesn't show tampering. It never appears on user-role messages, and `model` is null on these messages.